**Two ways Claude Fable 5.2 thinking blocks get dropped**

Claude Fable 5.2 thinking blocks can vanish from a conversation through a model switch or an account switch. If a router or fallback hands the conversation to Claude Opus 5, which can't read those blocks, the turns after the handoff proceed without them. If a stored conversation is replayed through a different account, the API drops blocks that another account produced. The remedy for the second case is to replay through the producing account or one linked to it.